**Keeping the MongoDB credential in your own process with Claude Managed Agents**

An agent on Claude Managed Agents can work with MongoDB Atlas data without the database credential entering its context or sandbox. The Claude Cookbook's fraud-review agent does this with custom tools: the agent issues a data-tool call, the session pauses at `requires_action`, and the application runs the query itself with `pymongo` before posting the result back. Because the queries execute inside the application's process, the credential stays there. The Python functions that do this work, such as the ones for `get_transaction` and `record_decision`, are the example's host-side handlers, collected in `HANDLERS`.